During a trial with a single shared Amazon Bedrock API key, Raj never told the app which Claude models to show, and the picker filled itself. Now his marketing agency is moving everyone to individual AWS sign-in inside the app, and he wonders whether he can skip that step again.

He can't. In Claude Desktop on 3P with Amazon Bedrock, models are listed in `inferenceModels`, which takes Amazon Bedrock inference-profile IDs such as `us.anthropic.claude-sonnet-5`. With a bearer token or a credential helper, the app auto-discovers available Claude models from the account if the key is unset, which explains the trial. With the other credential types, including in-app AWS sign-in, a named profile and identity provider sign-in, the list is required. Raj opens the configuration window and, under **Models**, adds a **Model list** entry with the inference-profile ID of each model he wants to offer.